**Q: I keep seeing "Dataverse" in the Claude plugin marketplace and have never touched it. Is it connected to Dynamics 365 somehow?**

Yes, it is. The marketplace listing for the Microsoft Dataverse plugin describes Microsoft Dataverse as the enterprise-grade data platform behind Dynamics 365 and Power Platform. By that description, both of those Microsoft offerings sit on top of Dataverse. The plugin that you saw on claude.com has the job of connecting AI coding agents to that platform, so that an agent can work with Dataverse on your behalf when you describe what you want in natural language.